A volunteer building online meeting rooms for a neighborhood association knows that the browser needs a token for the Zoom UI Toolkit. He is about to paste one into the settings file beside the app's credentials so it is always available. The UI Toolkit reference in the partner-built Zoom plugin, from Anthropic's knowledge-work-plugins repository, treats that token differently. It lists `VIDEO_SDK_JWT` under runtime-only values, apart from the standard `.env` keys, with this instruction: "Generate server-side and return short-lived tokens to the browser."

The volunteer therefore leaves `VIDEO_SDK_JWT` out of `.env`. His server holds `ZOOM_VIDEO_SDK_KEY`, the identity for token generation, and `ZOOM_VIDEO_SDK_SECRET`, used for server-side token and signature generation. While the app runs, the server creates the token and sends the browser a short-lived one. The secret itself remains off the client.